A developer points a recipe-scaling app at Claude Opus 5.6 on the Claude API, and the requests come back with a 400 error. The request body looks fine to him. A colleague then mentions that their organization's account was set up long ago so that request data isn't kept.

That setting, zero data retention, is a likely cause. Claude Opus 5.6 (`claude-opus-5-6`) requires 30-day data retention unless the organization is eligible to use it with zero data retention. On the Claude API, any request that fails this requirement returns a 400 error.

His next step is to find out whether the organization is eligible to run Claude Opus 5.6 with zero data retention; if it isn't, the model needs 30-day retention. Anyone using zero data retention or a cloud platform should check Anthropic's model-specific data retention requirements before adopting this model.